Benedikt maintains an open-source library and dispatches bug fixes to Claude Code before lunch. He used to return to sessions that had finished the code and then sat asking whether to commit and open a pull request.

That changed for background sessions in agent view, the research preview opened with `claude agents`. In Claude Code v2.1.198, a background session that had isolated its work in a git worktree began committing, pushing its own isolated branch and opening a draft pull request when it finished, instead of asking first. The branch it pushed was never `main` or `master`. The behavior applies to sessions that isolated their work in a worktree, so Benedikt should expect a pushed branch and a draft pull request from those, without a question beforehand.